**Letting the assistant add new alert rules**

After several incidents that no alert caught, Kofi, who owns his team's monitoring, would like the on-call assistant to be able to create alert rules. He knows its connections are supposed to be read-only and asks whether any route exists.

Anthropic's On-Call Kit (anthropics/oncall-kit) allows exactly one exception to read-only bindings. According to its `STACK.md` template, if `ONCALL.md` records the opt-in alert-editor extension, the `metrics`/alerting binding may carry an additive-only rule-creation credential. A binding is the link from a capability to a tool connection.

The extension must therefore be recorded in `ONCALL.md` for the exception to apply. `STACK.md` then shows whether the team opted in, the date and the credential's name, in this placeholder:

```
{{not opted in / opted in on {{date}}, credential: {{name}}}}
```